A night-shift technician faces a machine installed so recently that it has no work orders on file, and it has just stopped. With no past repairs to read, she wonders where a diagnosis could even begin.

The breakdown-diagnosis skill in Anthropic's Claude for Manufacturing plugin covers a new asset with no history, and says such a machine "is not a dead end." Claude is told to fall back on two things. One is the manufacturer's manual, where the fault code and symptom are matched to the troubleshooting tree and the page is cited. The other is sibling assets, meaning other machines of the same model, whose maintenance records are searched using the symptom's own words.

The skill also tells Claude to state which fallback it used, so she knows whether a candidate cause rests on the manual or on a sibling's record.